**Looking for a special helper-agent class**

Kwame is building a market research tool and wants his main agent to hand tasks to a helper. He keeps hunting through the Anthropic Python SDK for a dedicated helper type.

He doesn't need one. In a Claude Managed Agents multiagent team (beta `managed-agents-2026-04-01`), a worker, also called a subagent, is an ordinary agent with a model, a toolset and a system prompt, created through `client.beta.agents.create`. The orchestrator, the agent that plans and hands out tasks, can delegate to it because the worker's ID is listed in `subagents.predefined_agents` of the orchestrator's `multiagent` block:

```python
multiagent={
    "type": "multiagent_20261001",
    "subagents": {
        "type": "enabled",
        "predefined_agents": [{"type": "agent", "id": worker.id}],
    },
}
```

Here `worker` is the agent Kwame created first. Inline agents and workflow runs stay on by default with this type, so he disables both if only this worker should receive tasks.